Discarding unfamiliar Security posture activities can hide a risk acceptance. Anthropic's sample query for accepted risks matches `status == "accepted_risk"` and names no action at all, and a new action value can record an acceptance. If your SIEM (security information and event management) pipeline filters the Compliance API Activity Feed down to known values, such an activity never reaches the rule. Retain activities whatever they hold in `control`, `action` or `status`.